Parties, dates, terms, and particular clauses sit scattered through the text of each agreement, and a contract management system or searchable legal database needs them pulled out and sorted. Compliance checks benefit from the same organized information. Claude can do the pulling and sorting efficiently across legal documents. This capability is automated metadata extraction, and wanting it is one of the indicators for choosing Claude.